# Worked example: two findings, one security policy

Suppose a Rust developer reviews an application built on the Anthropic SDK for Rust and finds two security vulnerabilities. The first is in the SDK's own code, in the anthropics/anthropic-sdk-rust repository. The second is in a third-party dependency that the SDK uses. The repository's security policy, SECURITY.md, treats them differently.

**Sorting by scope.** The policy says it "applies to the code in this repository," so the first finding falls under it. The second belongs with the dependency's upstream maintainer, and the developer reports it there. Because she believes the dependency's vulnerability affects the SDK as well, she also gives Anthropic a heads-up, which the policy says is appreciated in that situation.

**Checking the version.** She looks at the policy's table of supported versions. Its only entry is "latest," marked "Yes," so she knows that the latest version is the one listed as supported.

**Drafting the report.** For the first finding she covers as much as she can of what the policy requests. She describes the vulnerability, lists the steps that reproduce it, and explains its potential impact. The policy also asks for a suggested fix if the reporter has one. She has an idea for a fix, so she includes it.

**Deciding about credit.** Recognition depends on her consent. Anthropic's policy states, "With your permission, we will acknowledge your contribution in the security advisory." She gives permission, which meets the condition for her contribution to be acknowledged in the advisory.